# Questions and answers on protecting your work and account in Claude for Government

**Will the web portal warn me before my browser session expires?**
Yes. The Claude for Government web portal shows a warning so that you don't lose unsaved changes. When the idle timeout (the limit on inactivity) is near, select **Stay signed in** to continue. When the maximum session length (a cap on total duration that your agency or organization can set) is near, the warning has no such button, and you need to save before the session ends.

**How do I get back to my page once the session has ended?**
Select **Reload** and sign in.

**I signed out another session from the Sessions tab. Is that computer locked out?**
Not necessarily. That action doesn't end your agency's single sign-on session with its identity provider, which may let someone at that computer sign back in without re-entering a password. Where that is a concern, for example on a shared computer you left signed in, sign the session out in the **Sessions** tab first and then contact your agency's identity team to end the single sign-on session.

**What if the Sessions tab lists a sign-in I don't recognize?**
Sign it out immediately. To be certain you have cleared everything, use **Sign out *N* other sessions**.

**The unknown session came back. Who handles that?**
Your organization's administrator does. Report a reappearing session, or anything else in the list that looks wrong, so the administrator can investigate through your agency's identity system.